A back-office supervisor at a brokerage keeps a printed list of points that staff check on every Japanese financial document. She would like a model to run the same list and propose fixes, but she does not know how such a request is usually structured.

Nomura Research Institute (NRI) built its document review system on Claude in Amazon Bedrock around this pairing. According to Anthropic's case study, the system uses prompts, meaning the text sent to the model, that contain two things: a complex Japanese document with specialized terminology, such as a financial document, and a checklist. With both in the prompt, the system identifies issues in the document and suggests corrections. Applied to the supervisor's case, the same pattern would place her list of points and the document under review together in the prompt.